On a laptop, a language-school's lesson-planning agent saved its notes without trouble. On the new production machine, jobs fail at once, with two messages side by side: `cannot create the memory store's folder` and `the worker host must make this mount path writable`.

Together these lines point to a permissions problem on the host. With Claude Managed Agents (beta) in a self-hosted environment, the SDK worker (Python, TypeScript or Go) places each attached memory store in its own directory under `/mnt/memory`. Here, the account that runs the worker isn't allowed to create directories there.

Creating the parent directory and handing it to that account solves it:

```bash
mkdir -p /mnt/memory && chown <worker-user> /mnt/memory
```

`<worker-user>` stands for the user the worker runs as. The failure appears only in the worker's log, because mount errors are not reported to the session.